**I'm new to the Compliance API. When an admin limits what a single MCP tool may do, or removes that limit, which activity should I be looking for?**

Look for `mcp_tool_policy_updated` in the results of GET `/v1/compliance/activities`. Its object is named McpToolPolicyUpdated, and it is written when the permission restriction for an MCP tool was set or cleared, so one type covers both of your cases. The record always has four identifying fields: `actor`, `mcp_server_id`, `mcp_server_name` and `tool_name`. Together they say who acted, on which server, and on which tool. Among its optional fields are `max_permission` (a string or null), `action` and `attestations`, as well as `id`, `created_at`, `organization_id` and `organization_uuid`.